**Doing other work inside the message loop**

Some Zoom Windows SDK apps need to run work such as `ProcessVideoFrames()` in the same loop that handles Windows messages, and to stop on their own flags. Polling with `PeekMessage` allows that: the main loop runs `while (!g_exit)`, flips `g_exit` to true when `WM_QUIT` arrives, and pauses 100 milliseconds each time around. The authentication wait takes the same shape:

```cpp
while (!g_authenticated && !g_exit) {
    MSG msg;
    while (PeekMessage(&msg, NULL, 0, 0, PM_REMOVE)) {
        TranslateMessage(&msg);
        DispatchMessage(&msg);
    }
    std::this_thread::sleep_for(std::chrono::milliseconds(100));
}
```

The Zoom plugin's Windows message loop guide calls this Pattern 3, the hybrid approach, and presents it as its own solution.